**Students want to know what the agent intends**

A coding bootcamp gives learners an agent on Claude Opus 5.6 that fixes bugs in their homework repositories. Instructors complain that it begins running tools immediately, so students miss the approach it is taking.

In agentic coding, Claude Opus 5.6 can start calling tools before telling the user its plan. Adding this to the system prompt gets the plan first:

```text
Before you start, tell the user in a sentence or two what you plan to do. While you work, give the user a short update alongside your next tool call whenever you start a major new part of the work, change your plan, or launch something slow.
```

In Anthropic's testing, the model then reliably shared its plan first, using about 10 percent more output tokens. The bootcamp should apply the edited system prompt to new conversations only.